While tidying up secrets, an engineer on a construction-estimate tool moves the app to a new service account, but one background worker still authenticates as the old one. That worker's requests, meant to be charged to building contractors, now return 403 `user_profile_not_billable`.

The tool charges contractors through linked billing (Claude Platform OAuth, beta). A Claude API request that bills a customer must authenticate in one of two ways: as the OAuth app's operator service account, which is the service account chosen for the app in the Claude Console, or with a customer's access token. Every other credential is refused with this error. That includes an API key that isn't bound to a service account, and a service account that operates no OAuth app, such as an operator that was replaced.

The contractors have nothing to do here. The engineer corrects the worker's request so that it uses an accepted credential.